**Q: My understanding is that setting `max_items = 0` on `anthropic_federation_issuers` fetches everything rather than nothing. Correct?**

Yes. In the Anthropic Terraform provider (`anthropics/anthropic`), `max_items` is a Number giving the maximum number of items that the `anthropic_federation_issuers` data source fetches. When it is unset or 0, all items are fetched.

The data source takes one other optional argument, `include_archived`, a Boolean that includes archived resources and defaults to false. Archived federation issuers are therefore left out unless you set it to true, as this configuration does:

```hcl
data "anthropic_federation_issuers" "all" {
  include_archived = true
  max_items        = 0
}
```